Mechanics at a bus depot query a maintenance assistant in two ways. Some describe a problem in their own words, like "engine shudders when idling". Others type a fault code straight from the dashboard. The depot's developer fears that tuning for one group means failing the other.

Hybrid search serves both. In a retrieval-augmented generation (RAG) pipeline, which retrieves document chunks for Claude to answer from, it pairs two methods. Semantic search uses embeddings and vector databases and brings contextual understanding, which fits the described symptoms. Lexical search with the BM25 algorithm brings the precision of exact term matching, which fits the fault codes. As taught in Anthropic's Claude with Google Cloud's Vertex AI course, the developer runs both searches in parallel on each question and merges their results into a single, more comprehensive result set.